A proprietary Claude Code plugin that is not open source is labeled `"UNLICENSED"`, and a copyleft one can use `"GPL-3.0"`. Permissive options are the popular `"MIT"`, the similar `"ISC"`, `"BSD-3-Clause"`, and `"Apache-2.0"`, which adds a patent grant. These six strings are the common choices that Anthropic's plugin-dev manifest reference names for the `license` field of the plugin manifest, `plugin.json`.

```json
{
  "license": "UNLICENSED"
}
```